**Code review: a custom `SessionStore` draft for the TypeScript Claude Agent SDK**

The draft below prototypes a session store, the adapter through which the Claude Agent SDK mirrors transcripts to external storage. It uses a `Map` for now, and the author plans to move it to a relational database.

```typescript
import type { SessionKey, SessionStore, SessionStoreEntry } from "@anthropic-ai/claude-agent-sdk";

const rows = new Map<string, SessionStoreEntry[]>();
const id = (k: SessionKey) => `${k.projectKey}/${k.sessionId}/${k.subpath ?? ""}`;

const store: SessionStore = {
  async append(key, entries) {
    const trimmed = entries.map(
      (e) => Object.fromEntries(Object.entries(e).filter(([, v]) => v !== null)) as SessionStoreEntry,
    );
    rows.set(id(key), [...trimmed, ...(rows.get(id(key)) ?? [])]);
  },
  async load(key) {
    return rows.get(id(key)) ?? null;
  },
};
```

**Blocking: entries are altered.** A `SessionStoreEntry` is a `{ type: string; ... }` object that the adapter must treat as an opaque JSON-safe value. Whatever `load` returns has to be deep-equal to what was appended, and dropping null fields breaks that. Remove the trimming.

**Blocking: order is wrong.** New batches go in front of old ones. Entries must be persisted in order and come back from `load` in that same order, so write `[...(rows.get(id(key)) ?? []), ...entries]`.

**Question: which optional methods do you need?** `append` and `load` are the only required ones. Add `listSessions` for `listSessions()`, `listSessionSummaries` for reading metadata in one call, `delete` for `deleteSession()`, and `listSubkeys` for subagent resume.

**Suggestion: read the reference first.** The `anthropics/claude-agent-sdk-typescript` repository has a runnable adapter per storage type in `examples/session-stores/`, and `anthropics/claude-agent-sdk-python` has them in `examples/session_stores/`. The one for relational databases and document stores uses Postgres (`examples/session-stores/postgres`, or `postgres_session_store.py` in Python). It saves each entry as JSON in its own row or document and orders entries by a key assigned on insert.